Every alert from Samira's incident server reaches every agent, and each team discards most of them in its own code. The payments team only cares about P1 problems in one service.

Subscription arguments in the MCP Events extension let the client state that up front. In SEP-3415 (created 2026-10-05, for protocol revision `2026-07-28` and later), each event type has an `inputSchema`, a JSON Schema for valid subscription arguments that mirrors the `inputSchema`/`arguments` pairing on tools:

```jsonc
"inputSchema": {
  "type": "object",
  "properties": {
    "severity": { "type": "string", "enum": ["P1", "P2", "P3", "P4"] },
    "service": { "type": "string" }
  }
}
```

Arguments may be filters that narrow the stream, such as `severity` or an email's `from`; transforms that modify payloads, such as `redact_pii`; or other server-defined configuration.